On an outgoing transaction the sender is always the user's own wallet, and on an incoming one the recipient is. That is why the TRES Finance server allows a rollup rule (a rule merging repetitive sub-transactions) to name a sender only when its direction is INFLOW, through `senderIdentifier`, and a recipient only when it is OUTFLOW, through `recipientIdentifier`. Two pairs are mutually exclusive as well: `senderIdentifier` with `originalSenderPrefix`, and `recipientIdentifier` with `originalRecipientPrefix`. These server validations are listed in tres-rollup-rules, a skill in the TRES Finance plugin for Claude Code.